**Activity (30d) and Users (30d) on an item's page**

**Activity (30d)** is the number of times a plugin or skill was used in the last 30 days. It appears on the item's page when you open that page from the **Inventory** tab in Claude's **Organization settings**, on Team and Enterprise plans. The same page shows **Users (30d)**, which measures something different: the number of distinct people in the organization who used the item over that period.